`bot did not register with the relay` is an Agent Battle setup error covered by the `/cwc-setup` playbook in anthropics/cwc-workshops. The playbook says to read `/tmp/mc-bot.log` for `[relay]` lines and to check that the event server answers from the participant's machine:

```bash
curl $EVENT_URL/api/config
```

If the event server is fine yet WebSockets cannot connect, the venue network may be blocking them, and the issue goes to the facilitator.